**Working in an open workbook**

An equity research associate has installed the earnings-reviewer plugin in Claude Cowork and keeps her model open in Excel. She would like changes made there, where she can look them over, and wonders whether Claude is supposed to generate a separate file instead.

The xlsx-author skill, from Anthropic's financial-services repository, says it should not be used in her setup. When the `mcp__office__excel_*` tools are available, which the skill calls Cowork plugin mode, Claude is told to use those tools. The stated reason is that they drive the user's live workbook with review checkpoints. The skill describes itself as "the file-producing fallback for headless runs," meaning managed-agent sessions with no Office app open. With the Excel tools present, her edits belong in the workbook she already has.